**A Haiku 4.5 session that resumes on Haiku 5.5**

Reopening a Claude Code session saved on Haiku 4.5 can put you on Haiku 5.5. This occurs when your `model` setting is `haiku` and that alias now resolves to Haiku 5.5. The rule covers sessions saved on any Haiku or Sonnet model: they use the model priority order on resume, not the saved model. Sessions saved on an Opus or Sonnet model get the same treatment when the setting is `opusplan`.